The workspace test on the Claude API relies on the `anthropic-workspace-id` response header. After you create separate workspaces for customers who are eligible for zero data retention (ZDR) and for those who aren't, send one request through each of them. The header's value should match the ID of the workspace that you meant to use. As long as ZDR access isn't on, pick a model that doesn't require data retention for this test.